# Worked example: a nightly issue digest with Claude Managed Agents

A team wants an agent to summarize new issues every night, remember what it already reported, stay within a spending limit and tell their application when it is done. Claude Managed Agents (beta) has a feature for each requirement.

**Schedule.** The team uses a scheduled deployment, which runs an agent on a recurring cron schedule. Deployments have deployment runs, and they support both pause and auto-pause. During a release freeze, the team pauses the deployment.

**Access.** The issue tracker is reached through an MCP server. Its credential goes in a vault, where Managed Agents stores MCP auth and API keys for CLIs and SDKs. Vault credentials come in three types: `mcp_oauth`, `static_bearer` and `environment_variable`.

**Recall.** To avoid repeating yesterday's items, the agent needs memory that outlasts a session. The team creates a memory store, which sessions receive as a `memory_store` resource. Stores offer versions, redaction and preconditions.

**Spending.** While testing with a session created directly, the team passes `budget` at session create to set a hard dollar cap. The amount is in cents, so "500" means $5. One test session hits the cap and pauses with `budget_reached`. The team changes the budget, which allows the session to resume, and removing the budget would have worked too. For the nightly schedule, they turn to deployment budgets.

**Notification.** The application does not poll. The team registers a webhook endpoint in the Console to receive session state changes. The handler verifies each delivery with HMAC. Since the payload is thin, the handler then fetches the details it needs from the API.